**The `max_tokens: 1` workaround and its replacement**

`max_tokens: 1` is a workaround some applications use to fill the Claude prompt cache: the request generates one token that nobody needs. Prefer `max_tokens: 0` wherever the request permits it. With zero, nothing is generated, so no reply has to be discarded, no output tokens are billed, and the call plainly reads as a warm-up. Zero is not permitted with streaming, extended thinking, structured outputs, a `tool_choice` of type `tool` or `any`, or inside Message Batches.